**Choosing which telemetry destination to test**

A test request in the Claude API picks its target through the URL. The ID of the telemetry destination, a string that begins with `tdst_`, goes between `telemetry_destinations/` and `/test` in the path, and this slot is the `destination_id` path parameter. Stating an API version is not required for the Test a Telemetry Destination endpoint, since its `anthropic-version` header is optional.